Ingrid's admin page lists her team's agent memory containers with a summary and an owner column. Her check for a missing summary never fires, and she isn't sure what the owner column can contain.

Both answers lie in the memory store object of the Managed Agents beta of the Claude API on Amazon Bedrock. When no description was set, `description` is an empty string, not null, so she should test for `""`. The `created_by` field identifies the caller that created the store, for example:

```json
"created_by": {
  "arn": "arn:aws:iam::111122223333:role/ExampleRole",
  "role_id": "AROAEXAMPLEID",
  "type": "role_actor"
}
```

Here the creator is an IAM role, given by its `arn` and `role_id`. `created_by` is null when no creator was recorded, so Ingrid's owner column needs a fallback for that case.